**Letting fewer cross-session messages through in one project**

Your organization's managed settings, a `--settings` flag, or your user settings may permit more inbound cross-session messages than you want in a given Claude Code project. The project local file, `.claude/settings.local.json`, can tighten that. Claude Code takes `hold` or `refuse` from it in preference to any of those three more permissive values. Set the value on the `crossSessionInbound` key:

```json
{
  "crossSessionInbound": "refuse"
}
```